**The `!fast` confirmation reply**

After `@Claude !fast` turns on fast mode in Claude Tag, Claude posts a confirmation that is visible to everyone in the Slack conversation. If the command also switched the session's model, the reply names the new one:

```text
Fast mode is on for this thread. Switched to claude-opus-5-5, since the previous model has no fast mode.
```

When the command is sent at a channel's top level, the word "channel" appears where this example has "thread".